No key has to appear in the constructor call when a TypeScript program creates its Claude API client. If the environment variable `ANTHROPIC_API_KEY` holds the key, both lines below produce a working client, because the Anthropic TypeScript SDK falls back to that variable whenever nothing else is passed:

```typescript
const shortForm = new Anthropic();
const longForm = new Anthropic({ apiKey: process.env["ANTHROPIC_API_KEY"] });
```

The setting spelled out in the longer form is the constructor's `apiKey` option.